For orders and invoicing through a supported live connection, a plant has two ERP choices, Oracle NetSuite or Infor M3, and it runs only one. Both are enabled in Claude, as is Microsoft 365. The remaining connector, Autodesk Fusion, differs in being the sole entry of the four declared in the plugin's own `.mcp.json`. Together these four make up the supported connectors of the Claude for Manufacturing plugin.